**Three tools, three policies: a case study in Claude Managed Agents**

A small retailer is giving its Claude Managed Agents agent three new custom tools. Custom tools run in the retailer's application, not on Anthropic's side: the session emits `agent.custom_tool_use` with the inputs, and the application replies with `user.custom_tool_result`. Each tool definition has room for its own `permission_policy`, placed next to `input_schema`. The choices are `always_allow` (the default), `always_ask` and `auto`.

The retailer's client already inspects `evaluated_permission` on each event and runs a call only when it is allowed or has been approved. For new tools behind a client like that, `auto` is the recommended setting, so the team starts there and looks for reasons to depart from it.

**`tag_product`** adds a label that can be removed later. It gets `auto`. The first draft of its description read "Product tagging." Since `auto` relies on a tool's name and description, the team rewrote it to state the change: "Add a label to a product's catalog record."

**`purge_draft_listing`** deletes a listing permanently. Effects that can't be undone call for `always_ask`:

```json
"permission_policy": { "type": "always_ask" }
```

**`issue_store_credit`** is often requested by shoppers in chat, and their messages are relayed to the agent. The team does not want relayed end-user text alone to make this tool run, which is another case for `always_ask`. The third case is any tool where a person must approve, and the store manager wants exactly that for credits.

No tool was left without a policy, because omitting the field would have meant `always_allow`.